A hobbyist who writes small games wants a confirmation step before Claude wipes his build folder, but he would like to test it for one evening before installing anything.

Blast Radius, a Claude Code mod that holds a risky shell command and shows what it would change, can be loaded for a single session. He clones the claude-code-playground repository, moves into its mods folder, checks the plugin and starts Claude Code with it:

```bash
git clone https://github.com/anthropics/claude-code-playground.git
cd claude-code-playground/claude-code/mods
claude plugin validate ./blast-radius
claude --plugin-dir ./blast-radius
```

The commands run from `claude-code-playground/claude-code/mods`, the parent of the `blast-radius` folder, which is why the path is `./blast-radius`. To see it work, the README suggests asking for something risky in a throwaway repo, such as "delete the build folder with rm -rf build". Claude Code 2.1.287 or later is required.